**Q: New to Code Review. My pull request adds `review-api.md` with some rules, and `REVIEW.md` on the default branch already has `@review-api.md`. Will the review of this same pull request use my new rules?**

It won't. Claude Code's Code Review reads `REVIEW.md` and the files it includes from one and the same commit, on the branch that `REVIEW.md` is read from. That branch is the pull request's base branch or the default branch. The pull request's own changes are never the source of these instructions.

Merge `review-api.md` into the branch that `REVIEW.md` is read from first, and its rules can then apply to reviews. That branch also has to be protected, since Code Review replaces `@` lines with file contents only for a `REVIEW.md` read from a protected branch.